The proposal card presents the skill that Claude suggests after a skill recording in Cowork in Claude for Mac (Pro, Max, Ultra, and Team plans). Claude starts a Cowork task, reviews the recording, and proposes one of two things. A new skill is marked NEW and offers "Save" or "Dismiss." If the recording overlaps an existing skill, Claude proposes changes to that skill instead; the card shows which skill it is based on and offers "Update" or "Dismiss." Expanding Content lets the user read the skill before deciding.